**Q: Fable 5.2, Opus 5.6, Sonnet 5.6, Haiku 5.5: which is quickest, and what do I pay for each?**

A: Claude Haiku 5.5 is the fastest of the four and also the cheapest.

| Model | Input / output per million tokens | Comparative latency |
| :--- | :--- | :--- |
| Claude Fable 5.2 | $8 / $40 | Moderate |
| Claude Opus 5.6 | $4 / $20 | Moderate |
| Claude Sonnet 5.6 | $2 / $10 | Fast |
| Claude Haiku 5.5 | From $0.10 / $0.50 | Fastest |

Size limits won't decide it for you, since all four have a 1M-token context window and 128K max output. Treat the latency labels as relative rankings within the lineup: actual latency depends on prompt length, output length, and thinking effort.